Someone who wants to manage a live Google Ads account through plain-language requests can find a plugin for that purpose among the plugins in the Claude marketplace (claude.com/marketplace/plugins). Its name is "OG for Google Ads: Manage, Audit & Report". The account it works on is the user's live one, and the way of working it offers is plain words.